**Q: I'm brand new to building skills for Claude. I named mine "My Cool Skill", the way I'd title a document. A readable title like that should be fine, shouldn't it?**

No, a name like that triggers the "Invalid skill name" error when you upload the skill. Anthropic's "The Complete Guide to Building Skills for Claude" gives the cause as a name that has spaces or capitals, and yours has both. The guide uses this very name as its wrong example:

```
# Wrong
name: My Cool Skill

# Correct
name: my-cool-skill
```

The `name` field belongs to the frontmatter, the YAML block between `---` lines in SKILL.md. The corrected version is all lowercase and has hyphens where the spaces were.